**`credential_limit_exceeded` and `domain_limit_exceeded` side by side**

`credential_limit_exceeded` and `domain_limit_exceeded` are separate Claude Tag API codes for a Bundle that has reached a limit. Both have status `400`.

| Code | Limit | Message |
|---|---|---|
| `credential_limit_exceeded` | Credentials | the bundle holds as many credentials as it can |
| `domain_limit_exceeded` | Domain entries | the bundle holds as many Bundle Domains as it can |

"Bundle Domains" is the messages' name for domain entries, which allow or block hosts. The Claude Tag API is in beta and available to Claude Enterprise organizations only.